Before touching anything, the lone developer at a wedding photography studio wants a way back. The studio's gallery tools use a Claude Enterprise MCP tunnel on Docker Compose with a certificate authority (CA) and key it supplied, and she is issuing a server certificate from a new CA.

The command replaces the old files in `data/own-ca/` and then runs setup. Ahead of the first run, and only then, she stores the old `ca.crt` (from `sudo cat data/own-ca/ca.crt`) beside the old `ca.key` in her secrets manager. Going back requires both, so they stay until the old CA is revoked. From the deployment directory, on the first host if hosts were added, she runs:

```bash
sudo install -m 0400 -o 65532 -g 65532 /path/to/ca.crt /path/to/ca.key data/own-ca/ &&
  docker compose run --rm -T setup
```

`/path/to` stands for the new CA's directory.